**Counting commits, pull requests, sessions and lines in Claude Code**

How many commits and pull requests did a developer create through Claude Code in a day, across how many sessions, and with how much code changed? The Claude Code Usage Report in the Claude API (`GET /v1/organizations/usage_report/claude_code`, beta) answers per user or API key. Git commits made with Claude Code's commit functionality are in `commits_by_claude_code`, pull requests made with its PR functionality in `pull_requests_by_claude_code`, distinct sessions started in `num_sessions`, and line totals across all files in `lines_of_code.added` and `lines_of_code.removed`. All four sit inside a record's `core_metrics` object.